# Annotated Python helper: preparing refused Claude output for continuation

Under the fallback credit beta on Claude Platform, some refusals return a token that lets a fallback model continue the partial response. In that case `content` holds nothing but the model's output, and the reason for the refusal sits in `stop_details.explanation`. This Python function works on content blocks as dictionaries and applies three required edits in their required order.

```python
def prepare(content, answered_ids, sending_server_side_beta):
    # 1. client tool_use blocks with no tool_result
    blocks = [b for b in content
              if b["type"] != "tool_use" or b["id"] in answered_ids]
    # 2. fallback block from an earlier server-side fallback
    if not sending_server_side_beta:
        blocks = [b for b in blocks if b["type"] != "fallback"]
    # 3. trailing whitespace on a final text block
    if blocks and blocks[-1]["type"] == "text":
        blocks[-1] = {**blocks[-1], "text": blocks[-1]["text"].rstrip()}
    return blocks
```

`answered_ids` identifies the client tool calls that have a `tool_result`. A `fallback` block may stay only when the retry sends a `server-side-fallback` beta, which the block needs. Trimming comes last, since the first two steps can change which block is final.

For a streamed response, collect the blocks and wait for the final `message_delta`, which delivers `fallback_credit_token` and `fallback_has_prefill_claim`. Inspect the retry's response in the same way, because a second refusal may bring a new token.

Expect the continuation to resume the text directly. Thinking stays on only when the partial output ended with a server or MCP tool result.

Before calling the helper, check the retry-form rules for your request. In those rules, `output_format` includes `output_config.format`, and a forced `tool_choice` refers to type `any` or `tool`.